**Before I build tooling around Claude's cache diagnostics, where does it stop giving precise answers?**

Plan for a time limit and a depth limit. For time: the Messages API compares your request against a stored fingerprint that it looks up by `previous_message_id`, and fingerprints expire after a short period. Run comparisons between closely spaced requests, because a long gap typically ends in `previous_message_not_found`. For depth: there is a comparison horizon. In a very long conversation where the only change sits deep in the message list, `cache_miss_reason` might have the type `unavailable` rather than pointing to an exact location. Your request is still processed normally in both situations, since diagnostics is best-effort, so have your tooling record these as turns with no comparison.